`message_start`, `content_block_start`, `content_block_delta`, `content_block_stop`, `message_delta` and `message_stop` are the six event types in Anthropic's example stream of Server-Sent Events (SSE) from the Claude Messages API, listed in the order in which they appear. Every event takes two lines. An `event:` line gives the name, and a `data:` line gives JSON whose `type` field repeats that name:

```
event: content_block_stop
data: {"type":"content_block_stop","index":0}
```